The type rules in the Claude for Manufacturing artifact style guide, `shared/artifact-style.md`, give each of three fonts a job. The display font, at weight 600, is for page titles and section headers only. The body font covers everything read as prose. Mono is for every number that sits in a column: counts, quantities, minutes, currency, part numbers, work order numbers and dates in a table. Mono is paired with this declaration:

```css
font-variant-numeric: tabular-nums
```